**What happens in the audit feed when an admin wipes a role's Slack channel assignment?**

The Compliance API emits `ccr_role_channel_assignment_deleted` in `GET /v1/compliance/activities`. It fires when an org owner or admin removes the channel assignment row of an RBAC (role-based access control) role. These assignments are the Slack channels whose Claude-in-Slack setup the role's holders may configure, and once the row is gone the role reverts to granting zero channels. The entry identifies the role through `role_id`, its tagged ID. To see how much access was dropped, read `previous_channel_count`, which counts the (team, channel) pairs assigned to the role before the deletion.